**Q: I do design work and heard Anthropic has something for checking accessibility. What is it, and how do I run it?**

That is the accessibility-review skill, part of the Design plugin in Anthropic's knowledge-work-plugins repository on GitHub. Its file is `design/skills/accessibility-review/SKILL.md`. The skill runs an accessibility audit of a design or page against the WCAG 2.1 AA standard. You invoke it with a slash command:

```
/accessibility-review $ARGUMENTS
```

Here `$ARGUMENTS` stands for whatever you want audited. The skill's argument hint is `<Figma URL, URL, or description>`, so you can hand it a link to a Figma design, a link to a page, or a written description of the design.